# Briefing for Team and Enterprise Owners: What Gates Claude Cowork

Claude Cowork, where members hand Claude a task to work through, is limited to paid plans: Pro, Max, Ultra, Team, and Enterprise. For organizations, several parts depend on beta status or on an owner's action.

| Capability | Team | Enterprise |
|---|---|---|
| Cowork in Claude Desktop for macOS, Windows, and Linux (beta) | Available | Available |
| Cowork on web and Claude Mobile | In beta | Available when an owner enables it |
| Claude in Chrome side panel | Available | An owner must enable Claude in Chrome and Cowork in the cloud |
| New Claude experience | Where "Chat and Cowork unified" is on | Where "Chat and Cowork unified" is on |
| Computer use | Beta, gradual rollout | Beta, gradual rollout |

The Chrome row names two settings for Enterprise, and both are required. Once members have the side panel, clicking the Claude toolbar icon begins a Cowork session immediately, with nothing to select.

The new Claude experience combines chat and Cowork. Members who have it see no "Chat" or "Cowork" options in the message box and simply describe a task in any conversation. Pro, Max, and Ultra plans have it as well.

That experience matters for computer use, the feature in which Claude clicks, types, and navigates a person's screen. Pro, Max, and Ultra plans include computer use. On Team and Enterprise plans it is reaching organizations gradually and does not function in tasks begun with the "Cowork" option. It works in the new Claude experience after an owner turns it on.